**Worked example: one session with the CoSens plugin**

Suppose a developer has added the CoSens plugin to Claude and wants a large module reorganized. The steps below show where the plugin's hooks (components that run at set events) are triggered and where three of its skills apply.

1. The developer opens a session. This is the event at which the SessionStart hook runs.
2. She types her request and submits it, which is the trigger for UserPromptSubmit.
3. Reorganizing a module is substantial work, so the recall skill is relevant. Its direction is for Claude to fetch durable project, user and decision context from cosens first.
4. The workflow skill also applies ahead of the task. It points Claude to the CoSens RSI tools in order to reuse Recipes, which CoSens describes as learned from completed work. The same skill covers learning reusable methods.
5. Ahead of a tool call, the PreToolUse hook runs.
6. Partway through, the developer confirms that a file-naming convention is meant to last. A short, confirmed-durable convention fits the remember skill, which tells Claude to save it to cosens using `memory_write`. Preferences, decisions and summaries that meet the same conditions are saved the same way.
7. If the conversation is about to be compacted, PreCompact runs beforehand.
8. Once Claude finishes responding, the Stop hook runs.

Those five hooks, SessionStart, UserPromptSubmit, PreToolUse, PreCompact and Stop, are the ones included with the plugin.